**Reading pending steps in a HIPAA-ready organization**

When a HIPAA-ready organization migrates Claude Desktop from a cloud provider to Claude Enterprise, some computers may keep reporting `in_progress` in `history-import-status.json`. Their `pending` field, the list of steps not yet run, shows `skills` and possibly also `marketplaces` and `plugins`. If nothing beyond those steps appears, the admin treats the entry as finished. This behavior belongs to older releases, because these three steps are no longer left in `pending` starting with Claude Desktop 18.19841.0.